Web tools change their default when you upgrade self-hosted Claude Managed Agents from 0.14.0 or earlier: `web_search` and `web_fetch` are off until you turn web tools on. Leaving them off affects agents in two ways. An agent that names either tool and leaves that tool on can't start sessions. Any other agent loses the tools, and no error tells you so.